All the `openssl` commands succeeded on a pet-boarding startup's host, and the developer now asks how Anthropic is supposed to trust files that exist only on her disk.

She has to register the CA. In the manual flow for MCP tunnels on Claude Platform (research preview), Anthropic verifies the tunnel's inner TLS handshake against the CA registered in the Claude Console. The file to provide is `data/ca.crt`.

On the tunnel detail page, scroll to **Certificates** and click **Add certificate**. There are two ways to supply it. **Choose file** uploads it directly and accepts `.pem`, `.crt` and `.cer` files. Alternatively, print the certificate and paste the output:

```bash
cat data/ca.crt
```

The **Needs certificate** badge next to the tunnel's name goes away once a certificate is registered, which tells her the step is done.